**Decision record: one workspace and environment per customer**

*Status:* accepted.

*Context.* Our spreadsheet-automation product lets each customer's agent run untrusted code. We use self-hosted sandboxes for Claude Managed Agents, a beta feature under the header `managed-agents-2026-04-01`. It is offered on the Claude API, Claude Platform on AWS, and Claude Models on Google Cloud (Anthropic managed). We chose the Claude API.

Our workers, the processes that claim work and run the agent's tools, authenticate with the environment service key, `ANTHROPIC_ENVIRONMENT_KEY`. Whoever holds that key can poll the environment's work queue and submit results back to sessions. Its scope is a single environment's queue, so how we group customers into environments sets how many sessions one key can touch.

*Options.*
1. All customers share one environment. Its key reaches every session in it.
2. Each customer is treated as a trust boundary and receives a separate workspace and environment. Each key reaches that customer's sessions only.

*Decision.* Option 2, the layout that Anthropic suggests considering when untrusted code runs in the sandbox.

*Consequences.*
- We hold one key per environment. All of them live in the secrets manager, and none goes into an environment file or a sandbox image.
- Rotating keys is our job. A suspected exposure triggers immediate rotation of the affected key.
- A move to a cloud platform reopens this record, because workers there use the platform's credentials instead of the environment service key. On Claude Models on Google Cloud (Anthropic managed), we would write our own worker against the Environments Work endpoints. Its IAM role would apply to every workspace in the Google Cloud project, so each untrusted workload would need its own project.